A study group of three business majors has been taking "AI Fluency for students" on Claude Academy together. Before the final quiz they start building a shared review sheet, but they disagree about what belongs on it, and the draft keeps growing with unrelated notes about AI.

The quiz's stated topics settle the argument. The final quiz of this Claude Academy course revisits the 4D Framework, the use of AI as a learning partner, the use of AI in career planning, and what it means to be the human in the loop. The group can give its sheet one heading for each of those four areas and sort their course notes under them. Those are the areas that the 8 questions return to, and each member needs 80% or higher to pass.